**Paying by bank transfer or debit card on self-serve Claude Enterprise**

An organization that wants to pay by bank transfer or debit card can do so after it has finished moving from Claude Team to self-serve Enterprise, when those two options are available alongside credit card. During the migration, though, only credit card payments are accepted. The details carried over from earlier Team plan payments are already saved in the upgrade flow, and the control for editing them is the pencil icon.